Turning a markdown outline into a structured teacher document calls for a mapping from headings and fields to block types. For math plans the mapping works this way: bold fields become `labeled` blocks; the standard, misconceptions and exit ticket come in through `from_shared` blocks; and every `##` heading opens one of the document's `sections`, with its body supplying the blocks. The rule applies to the `teacher_plan` document produced by the `k12-lesson-differentiation` skill, as set out in its math reference file in anthropics/k12-teacher-skills.